Limit resets that are still unused should be spent before a cancelled Claude Pro, Max, or Ultra plan ends. Anthropic can't guarantee that they will be available if the person resubscribes later. Since a cancelled plan stays usable until the end of the current billing period, the subscriber has until then to use any limit resets that remain on the account.